Every so often, Elena's progress log prints `undefined` where a step's identifier should be, although the update itself went through. Her TypeScript code reads only `input.taskId` from each status change.

In the Claude Agent SDK, the streamed input of a `tool_use` block is the raw shape the model emitted. Before execution, Claude Code repairs some close-but-incorrect key names, mapping `id` or `task_id` to `taskId` and `active_form` to `activeForm`. That repair is not reflected in the stream, so a `TaskUpdate` call can reach her code under a different key. She should read the fields defensively:

```typescript
const taskId = input.taskId ?? input.id ?? input.task_id;
```

The Python equivalent is:

```python
task_id = block.input.get("taskId") or block.input.get("id") or block.input.get("task_id")
```

`TaskUpdate` is one of the task-tracking tools, available by default on Claude Opus 4.7, Claude Sonnet 4.6, Claude Haiku 4.5 and earlier models, and by opt-in on others.